# Rollout checklist: `managedMcpServers` on a fleet with mixed app versions

Several settings in the `managedMcpServers` list of Claude Desktop on 3P behave differently on versions that predate them. Work through these checks while some devices are still behind.

- [ ] **Every local entry has its own `command`.** Older versions skip `platformOverrides`, the per-operating-system block, and use the entry's values. They, along with some later versions, drop a `stdio` entry whose `command` appears only in an override. Write the Windows values at the entry level for now.

- [ ] **Environment helpers fail on missing arguments.** `envHelperArgs` hands an ordered array of strings to the `envHelper` script that prints a server's environment variables, but a version unaware of the setting sends none. Confirm also that no argument is empty, contains a double quote, percent sign or control character, or holds a secret; arguments show up in the app log and to other processes. A bootstrap-delivered value needs user approval unless machine-scoped device management set the bootstrap address, a default that `trustBootstrapDelivery` overrides.

- [ ] **`WebFetch` is in `disabledBuiltinTools`** if any entry uses `replacesBuiltinTools` to send web fetch through a server tool. This covers older versions, and also Claude Code outside the app and groups without the server. Rules and hooks should target `WebFetch`, and next to a `domain:` deny or ask rule the replacement tool has to return `destination_url` in its structured content.

- [ ] **Plugin permissions are mirrored.** An entry with `transport` set to `policy-only`, which sets a plugin server's tool policy, is dropped by older versions, which apply `orgPluginSettings` in its place. Keep the same permissions there until the fleet is updated.

- [ ] **The list is not made up solely of `policy-only` entries.** Hold off on such a list until every device is updated.